A nightly script at a retail company pulls Claude spend per API key into a warehouse, but some keys never show up. The script makes one request and stops.

The Claude API's beta Get Cost By Dimension endpoint returns its rows across pages. When the response's `has_more` is true, the script must pass the `next_page` cursor as the `page` parameter, keeping the other parameters unchanged, and repeat until `has_more` is false.

```bash
curl -G https://api.anthropic.com/v1/organizations/analytics/cost \
    -H 'anthropic-version: 2026-10-21' \
    -H 'anthropic-beta: analytics-usage-cost-2026-08-24' \
    -H "Authorization: Bearer $ANTHROPIC_API_KEY" \
    -d 'starting_at=2026-09-01T00:00:00Z' \
    -d 'group_by[]=api_key_id' \
    --data-urlencode "page=$NEXT_PAGE"
```

Here `$NEXT_PAGE` holds the previous response's `next_page`, which is null once `has_more` is false. A cursor can expire after the underlying data refreshes; the request then returns HTTP 410 and the script restarts from the first page.